**Q: I assumed that once a user approves signing in with Claude on our connector, we can run Claude on their account and the cost goes to them. Is that how it works?**

No. When a sign-in asks only for the user identifier (`sub`), the email address and the name, approving it doesn't let your OAuth app use Claude on the person's behalf, and it doesn't let the app bill them. What you get from such a sign-in is a signed ID token from `auth.claude.com` that tells your authorization server who the person is.

Your product also never receives the credentials that the person uses to sign in to Claude. The person approves your request on Claude's approval page, which shows your OAuth app's name and the details that it asks for. Signing in with Claude is in beta.